`org_hipaa_full_configuration_enabled` is the Compliance API activity type that marks the unified HIPAA configuration being enabled for an organization. It is returned by the activity feed at `GET /v1/compliance/activities`. The unified HIPAA configuration is an extension of the HIPAA configuration: it carries that configuration over to unified Claude, to Claude Code cloud sessions and to other cloud features.